How wide should an upfront type check on Claude API responses be? The answer picks the tool in the Anthropic Java SDK. For a single response object already in hand, call `validate()` on it. When the check belongs to one request, give that call the options object `RequestOptions.builder().responseValidation(true).build()`. To make it the default for all method calls, set the flag while building the client:

```java
AnthropicClient client = AnthropicOkHttpClient.builder()
    .fromEnv()
    .responseValidation(true)
    .build();
```

All three confirm upfront that the response is completely well-typed, which the SDK doesn't do by default.